A developer who asks for joining by topic or session, custom rendering, or attaching and detaching video is describing custom real-time video app behavior, and the partner-built Zoom plugin tells Claude to send such requests to the Zoom Video SDK. For those Video SDK join flows, Claude is told not to change over to Zoom's REST meeting endpoints. Both instructions appear in the hard routing guardrail, marked "Read First", of the plugin's `build-zoom-video-sdk-app` skill in Anthropic's knowledge-work-plugins repository.